**Asking for an expense decision with two buttons in Zoom Team Chat**

When a Zoom chatbot needs someone to accept or refuse an expense, it can encode both the decision and the expense ID in each button's `value`:

```javascript
{ "text": "Approve", "value": `approve_${expenseId}`, "style": "Primary" },
{ "text": "Reject", "value": `reject_${expenseId}`, "style": "Danger" }
```

These two items fill an `actions` block, which follows a `fields` block in the message body, and the head reads "Expense Approval Required". In the Zoom plugin's Team Chat samples reference, this message is the sending half of the approval workflow pattern in Zoom's zoom-erp-chatbot-sample.